The plan-payroll skill belongs to Anthropic's Small Business plugin, published in the anthropics/knowledge-work-plugins GitHub repository. It runs a payroll-confidence chain made of three other skills, always in the same order. First, cash-flow-snapshot forecasts cash across the payroll window. Next, invoice-chase ranks overdue invoices and drafts reminders to close any gap. Last, payroll-prep assembles timesheets, flags every anomaly and stages the run. The chain never presses the payroll button; submitting payroll is left to the business owner.